# How to Build the Linux Qt Video Client from the Zoom Plugin

The partner-built Zoom plugin in the `anthropics/knowledge-work-plugins` repository includes a guide called SDK Wrappers and GUI Integration. Its Linux Qt example, `VideoSDKQtDemo`, displays Zoom Video SDK frames in a Qt widget. These steps cover the build file and the frame callback.

**Step 1: Set the toolchain and find dependencies.** The project needs CMake 3.14 or later and compiles as C++17. Qt supplies the Core and Widgets components, and the Qt5 call can replace the Qt6 one. ALSA is found for audio.

```cmake
cmake_minimum_required(VERSION 3.14)
project(VideoSDKQtDemo)
set(CMAKE_CXX_STANDARD 17)
find_package(Qt6 COMPONENTS Core Widgets REQUIRED)
# Or: find_package(Qt5 COMPONENTS Core Widgets REQUIRED)
find_package(ALSA REQUIRED)
```

**Step 2: Link the executable.** Four items go on the link line, ending with the native Zoom SDK library in the project's `lib` folder.

```cmake
target_link_libraries(VideoSDKQtDemo
    Qt6::Core Qt6::Widgets
    ${ALSA_LIBRARIES}
    ${CMAKE_SOURCE_DIR}/lib/libvideosdk.so
)
```

**Step 3: Receive and convert frames.** Derive `VideoCallback` from `IZoomVideoSDKRawDataPipeDelegate` and override `onRawDataFrameReceived`. Each frame arrives as a `YUVRawDataI420` pointer, and the helper `convertYUV420ToRGB` turns its buffer into a `QImage`.

**Step 4: Update the widget on the main thread.** Wrap the call to `updateFrame` in `QMetaObject::invokeMethod` with `Qt::QueuedConnection`. Qt's event system then runs the update on the Qt main thread, which makes it thread-safe.

```cpp
class VideoCallback : public IZoomVideoSDKRawDataPipeDelegate {
public:
    void onRawDataFrameReceived(YUVRawDataI420* data) override {
        QImage frame = convertYUV420ToRGB(data->getBuffer(), 
                                           data->getWidth(), 
                                           data->getHeight());
        QMetaObject::invokeMethod(m_videoWidget, [this, frame]() {
            m_videoWidget->updateFrame(frame);
        }, Qt::QueuedConnection);
    }
    
private:
    QtVideoWidget* m_videoWidget;
};
```